**Saving a legal research folder as a project**

A project in the Claude desktop app can be created from the working folder used for a legal research memo in Claude Cowork, meaning the folder that holds the request, the facts and a house-format memo. Once the folder is saved as a project, the memo format, the instructions and memory stay attached for the next research question.